**Amplitude, Clay and Rogo on Claude Managed Agents**

Amplitude, Clay and Rogo were the three customers Anthropic named on May 19, 2026 as using Claude Managed Agents with sandbox providers. Amplitude was building Design Agent, an internal tool for on-brand production UI and marketing design, with Cloudflare for tighter observability and control. Clay's GTM engineering agent, Sculptor, built, tested and monitored workflows autonomously with Daytona. Rogo, an AI platform for institutional finance, was building an analyst agent with Vercel Sandbox to handle proprietary data securely.